The datapack-builder skill in Anthropic's Investment Banking plugin attaches a critical format note to its Operating Metrics tab: "NO dollar signs on operational metrics. These are quantities, not currency." Whole numbers are written with commas, so the correct display is 1,250 and not $1,250. Rates are shown as percentages, for example 95.0%. Units such as customers, employees, stores or square feet are clearly specified, and numbers are right-aligned.